**`fileSuggestion` and `respectGitignore` in Claude Desktop's Code tab**

`fileSuggestion` and `respectGitignore` are Claude Code settings that the `@` file picker bypasses in a local session of Claude Desktop's Code tab. The picker builds its own file list, so it doesn't run the command set in `fileSuggestion`, and it doesn't read `respectGitignore`. Both keys still apply in the terminal, which means there is no need to remove them.